Customers of a hotel-booking chatbot sometimes hit a dead end: the Claude API returns a 400 saying "The block is bound to a different conversation," and the chat shows a generic failure. Nobody on the team sees it happen.

That error means a thinking block failed the prefix check, as when content before it changed. In production, the team should log each of these errors and handle them in code so the guest's conversation carries on. That means sending the beta header `thinking-binding-controls-2026-08-01` with `thinking.block_binding.prefix_mismatch_behavior` set to `"error"` on every request. When the 400 arrives, that one conversation switches to `"drop_block"` for all later requests, and the code sends again once.

A team that leaves `prefix_mismatch_behavior` unset has a different job. Failing thinking can then reach Claude, so they should watch production traffic for it.